**Which Claude Desktop sign-ins get operating system encryption**

On Windows and Linux, an unencrypted credential can sit on a device running Claude Desktop on Claude for Government: the user's sign-in to a server declared by a plugin. Its storage differs from that of the connector credentials that do receive protection. The credentials encrypted through DPAPI on Windows or macOS Keychain on Mac are the OAuth tokens belonging to the built-in Microsoft 365 connector and to connectors that an administrator adds, each held on the individual user's device.